Support tickets pile up at a home-brewing recipe site: customers can't log in with their Claude accounts, yet the staff on the test list can. That morning, a developer had pointed the app's homepage from `example.com` to `app.example.com`, and he reverted it when the complaints began.

The revert doesn't help. For a live OAuth app using Sign in with Claude (a beta service), adding, removing or changing the homepage's hostname restricts sign-in to test users until Anthropic approves it. A subdomain counts as a change, and so does `www.`. Restoring the old hostname leaves the limit in place.

The edit saved at once and sent the app back to review, so customers regain access on approval. This is why the hostname should be final before an app is first published.